**`ZOOM_SECRET_TOKEN` or `WEBHOOK_SECRET_TOKEN`**

`ZOOM_SECRET_TOKEN` and `WEBHOOK_SECRET_TOKEN` are alternative names for one entry among the standard `.env` keys for Zoom RTMS. The RTMS reference of the partner-built Zoom plugin for Claude, in the GitHub repository anthropics/knowledge-work-plugins, says that one or the other is required when validating events and that it is used for event signature verification. The value is found in Zoom Marketplace under Event Subscriptions -> Secret Token.